The authentication reference of the mcp-integration skill, in the plugin-dev toolkit for Claude Code plugins, has a short list of known OAuth-enabled Model Context Protocol (MCP) servers. It names three entries: GitHub, Google services and custom OAuth servers. The first two carry the qualifier "when available", while custom OAuth servers are listed without that condition.